The payload of `user.define_outcome`, the Claude Managed Agents (beta) event that asks for one graded deliverable, has three parts beyond its `type`. `description` says what to produce. `rubric` is an object of the form `{ type: "text", content: "<rubric string>" }` holding the criteria. `max_iterations` is optional, with a default of 3 and a maximum of 20. In TypeScript, with `STARTER_RUBRIC` defined as a Markdown string of criteria and `session` already created:

```typescript
await client.beta.sessions.events.send(session.id, {
  events: [
    {
      type: "user.define_outcome",
      description: "Write a competitor-pricing report as report.md",
      rubric: { type: "text", content: STARTER_RUBRIC },
      max_iterations: 5,
    },
  ],
});
```